**Will re-sending an unchanged list make a Claude Tag Bundle learn a repo's new name?**

*I thought any update call would sync things after a GitHub rename.*

It won't. A Bundle stores each repository's name as of the last change to the list holding it, and that stored name affects when the API accepts a former name. Stored names stay untouched after:

* A request that changes nothing
* A removal-only request, when your organization stores data outside the US
* A removal-only request, when your organization uses, might use, or couldn't be checked for a customer-managed encryption key (CMEK)

Reads show GitHub's current names, which can differ from the stored ones. This applies to Update Bundle Repositories in the beta Claude Tag API, available to Claude Enterprise organizations only.